`anthropic-efs:<OrganizationId>:<UserProfileId>` is the external ID that the ingest, read, maintenance, media-erasure and verify roles all demand when an Enterprise Frontier Safeguards (EFS) stack for a customer-held Amazon S3 bucket is deployed with a UserProfileId. OrganizationId is the Anthropic organization ID, and UserProfileId is one customer's `uprof_` ID. If UserProfileId is empty, the `sts:ExternalId` value shortens to `anthropic-efs:<OrganizationId>`. The shorter form has a wider reach: the roles then accept calls that Anthropic makes for the whole organization, and those can include the company's other customers.